Nobody can look up, model by model, whether a prompt cache warm-up will serve Claude API requests that use extended thinking. The warm-up, a `max_tokens: 0` call, must omit `thinking.type: "enabled"`, a setting that only Claude Mythos Preview and Claude 4.6 and earlier models accept. Its usefulness then turns on an undocumented detail, namely where the chosen model renders the thinking configuration. The practical approach is to send the warm-up without the setting, follow it with the first real request, and see whether the warmed cache was read by looking at `cache_read_input_tokens`.